**Catching a changed experiment and sorting new questions**

Settings that changed partway through an experiment were caught and fixed early at Anthropic with help from an agent that delivers several readouts a day while a launch or experiment is being monitored. Elsewhere, each new post in the data questions channel gets one of three treatments: a direct answer, a deeper investigation, or a handoff to a human. Anthropic's data team, writing on August 13, 2026, credited the first to its test-monitoring loop and the second to its triage loop, both automated tasks run by Claude Tag.